**A conversation between two engineers about threads and summaries**

"Our tutoring app runs on message threads on the Claude API," said Priya. "I want a button that summarizes the session whenever a lesson ends."

"That describes on-demand compaction," said Tomás. "You send the `compaction` parameter with the `compact-2026-09-04` beta header and get a signed summary block back. The catch is that it isn't available with message threads."

"Do threads have no compaction at all?"

"A thread accepts one form of threshold compaction, the kind triggered at a token threshold. That holds on the Claude API, Claude Platform on AWS and Claude in Microsoft Foundry."

"Say we drop threads. Can we have the button and keep a threshold as a fallback on the same calls?"

"No. `compaction` and `context_management` can't go in one request, and `compact_20260112` can't run on a request that carries a signed block."

"Students shouldn't sit waiting, and the last exchange must stay exact."

"Combine the two variants. Background compaction lets the chat continue while the summary is written, and the variant that keeps recent turns preserves them word for word. If you send thinking blocks back with either, the guidance on compaction and preserved thinking applies."

"Is our model covered?"

"On the Claude API the beta runs on the Messages API for Claude Haiku 5.5; Claude Sonnet 4.6, 5, 5.5 and 5.6; Claude Opus 4.6, 4.7, 4.8, 5, 5.5 and 5.6; Claude Fable 5, 5.1 and 5.2; and Claude Mythos 5, 5.1, 5.2 and Mythos Preview."